**Q: Small thing, but when Claude Code asks permission for something and I keep pressing an arrow key, the selection no longer loops around. Did my terminal break?**

Your terminal is fine. Claude Code 2.1.327 changed the arrow keys on most permission prompts so that they stop at No instead of wrapping around. Number keys got a related rule in the same release: typing a number past the last answer moves to No. On a prompt with three answers, for example, typing 4 moves the selection to No. The change covers most permission prompts rather than all of them, so a few prompts may not follow these rules.